Farid operates the gateway between his company's developers and Amazon Bedrock. It does two unusual things to streaming responses: it drops the `Content-Type` header, and it re-emits the stream as server-sent events.

When a Bedrock streaming response has a missing or empty `Content-Type`, Claude Code by default assumes that a gateway lost the header but left everything else alone. It decodes the body as Bedrock's binary event stream, and streaming keeps working. Farid's gateway breaks that assumption, because the body has been converted too.

From Claude Code v2.1.239, this variable makes Claude Code read the header-less body as server-sent events:

```bash
export CLAUDE_CODE_DISABLE_BEDROCK_CONTENT_TYPE_DEFAULT=1
```

It is meant only for gateways that re-emit the stream in that format. A gateway that merely drops the header should be left on the default.